`tool_parameters` is the key attribute for auditing which commands Claude Code ran and which files it touched. The audit requires `OTEL_LOG_TOOL_DETAILS=1` and uses two OpenTelemetry events: `tool_result` for calls that were executed, and `tool_decision` for rejected Bash commands. A second key attribute, `tool_input`, is available on `tool_result` only.